Sometimes a warning label is not enough, for instance when a long translation has to reach its last line. Output from the Claude Messages API that was cut off by token limits or by the context window can be extended instead of merely flagged: the application continues generating from where the text left off. The trigger is a `stop_reason` of `max_tokens` or `model_context_window_exceeded`. Requests with the Resumable Messages beta enabled use a different procedure.